Status is the last of the seven fields in the risk register used by the risk-assessment skill in Anthropic's Operations plugin. It takes one of four values: Open, Mitigated, Accepted or Closed. The register documents each risk individually, so every entry carries its own Status alongside its Description, Likelihood, Impact, Risk Level, Mitigation and Owner.